The `request-id` header on a Claude API response carries a value such as `req_018EeWyXxfu5pfWkrYcMdjWG`, which developers should include when reporting a request to Anthropic. Python code usually doesn't have to read the header itself. For most methods, including `client.messages.create()`, the Anthropic Python SDK copies the header onto the returned object as the `_request_id` property, ready to be logged.

```python
from anthropic import Anthropic

client = Anthropic()

message = client.messages.create(
    max_tokens=1024,
    messages=[{"role": "user", "content": "Explain recursion briefly."}],
    model="claude-opus-5-6",
)
print("request:", message._request_id, "usage:", message.usage)
```